**Q: I'm signed in to our org and also have an API key in my environment. Our admin uses `allowedAdminConsoleOrgUUIDs`. Which one do my Claude Code requests actually go through?**

While you're signed in, the computer follows your organization's Enterprise Admin Console. If Claude Code is using the connection defined there (the provider or gateway on the **Connection** page), model requests go to that connection and your key sits idle. When Claude Code isn't using the console's connection, it depends on the key. A key for the Anthropic API still goes unused, but a key paired with an address configured on the computer keeps working. Either way, hooks and MCP servers still receive `ANTHROPIC_API_KEY` and `ANTHROPIC_AUTH_TOKEN`.